**Checklist: moving an existing spreadsheet into Claude Sheets**

Claude Sheets places a spreadsheet inside Claude and is in beta on Pro, Max, Ultra, Team, and Enterprise plans.

1. **Confirm the move makes sense.** Claude Sheets suits trackers, budgets, plans, and models that a team updates with Claude. A file that has to remain in Excel or Google Sheets belongs with Claude for Excel or Claude for Google Workspace, which bring Claude to the file where it is. Macros, VBA, Power Query, DAX, and print layout from Excel are not supported in Claude Sheets.
2. **Bring the data in.** Import a CSV file, import from Excel, or import from Google Sheets. Pasting from Excel or Google Sheets also works.
3. **Check the table.** When a block of cells with a header row is recognized as a table, it takes on a table look and its header stays in view while you scroll.
4. **Arrange rows and columns.** Right-clicking a row number or column letter lets you freeze, group, move, or resize it. For merged cells, select them, right-click, and choose "Merge cells."
5. **Set formats.** "Number format" in the toolbar displays currency, percentages, dates, and more.
6. **Clean up labels.** Press Ctrl+H, or Cmd+Shift+H on Mac, to replace text across the current tab or within a selection. Formula results, dropdowns, and checkboxes can't be changed this way. Ctrl+/ (Cmd+/ on Mac) with a cell selected lists every shortcut.
7. **Take it back out when needed.** Export the sheet as .xlsx or CSV to download it, or use "Send to" to carry on in another tool.